**Renaming an Anthropic service account in Terraform**

*I want to change the name on our CI service account. A federation rule points at it. Anything to watch for?*

Yes. In the Anthropic Terraform provider, a rename of an `anthropic_service_account` replaces the account. The Claude API won't archive the old account while a federation rule, which lets a workload act as that account, still targets it. Set `create_before_destroy` in the resource's `lifecycle` block so that the replacement is created before the old account is removed:

```hcl
resource "anthropic_service_account" "ci" {
  name        = "research-ci"
  description = "Deploys the research team's agents from CI."

  lifecycle {
    create_before_destroy = true
  }
}
```